An operations developer at a hotel chain hosts the server for a guest-request agent, with model calls going to Microsoft Foundry. He wants a Claude model that shipped after his server's release. His account calls the model by exactly the name the Claude API uses, so he figures there is nothing to translate and plans to skip the mapping.

The mapping is still needed. On a self-hosted Claude Managed Agents server with `inference.provider` set to `foundry` or `vertex` (Claude Models on Google Cloud, Google managed), a model newer than the server's release goes in `model_id_overrides`. If the account uses the Claude API ID, the entry maps that ID to itself, so the same ID appears on both sides.

He adds that entry in the server's settings file and restarts the servers, which any settings change for a newer model calls for.